Two colleagues at a wholesale flower distributor disagree about tone. One summarizes their workbook-handling instructions for Claude as "I can help you process Excel files". The other prefers "You can use this to process Excel files".

Neither wording is right for an Agent Skill on Claude Platform. A Skill is a `SKILL.md` file of instructions, and its `description` field must always be written in third person. The description is injected into the system prompt, and an inconsistent point of view there can cause discovery problems, where discovery means Claude finding the Skill that suits a request.

The recommended style drops both "I" and "you": "Processes Excel files and generates reports". With a trigger added, their frontmatter line reads:

```yaml
description: Processes Excel files and generates reports. Use when working with order workbooks or .xlsx files.
```